A florist's card-message writer makes plain Claude API calls with no tools. Its developer finds six runtime columns in the eval report, wants only token counts, and has begun sketching custom code to load the run directory.

That code is unnecessary. In the hillclimb report, an adapter reads the run directory and a renderer produces `report.html`. When `perf_fields` is absent, the renderer falls back to `cost_usd`, `in_tokens`, `out_tokens`, `web_searches`, `tool_calls` and `latency_s`. The built-in adapter passes `perf_fields` through from `.claude/hillclimb/<flow>/_state.json` when present, so writing that file overrides the columns:

```json
{
  "perf_fields": [
    { "id": "in_tokens" },
    { "id": "out_tokens" }
  ]
}
```

The same pass-through applies to `metrics`, so the list of graded criteria can be set in that file as well.